**Tool call finishes, person types "thanks, now summarize." What happens to Claude's earlier reasoning?**

*Assume a model that doesn't preserve thinking, with prompt caching on.*

It is removed. On Claude models that don't keep earlier thinking, a user block that isn't a tool result, like that plain text message after the tool-use exchange, causes all previous thinking blocks to be stripped from context at that point. The prompt cache is invalidated too: messages that follow those thinking blocks drop out of the cache. Sending only tool results would have left it valid.

This applies to models other than Claude Opus 4.5 and later Opus models, Claude Sonnet 4.6 and later Sonnet models, Claude Haiku 5.5, and the Claude Fable and Claude Mythos models, which preserve thinking by default.